**Can I zoom in on one part of the market after Claude Cowork finishes a sizing?**

*The overall numbers are useful, but one slice looks far more attractive than the rest. Do I have to write a whole new brief for it?*

A follow-up prompt in the same Cowork conversation does the job. You can ask Claude to focus its research on a particular vertical, a company size or a geographic sub-market. Here is an example that narrows by company size:

```
Drill into the mid-market segment (100-500 employees). What's the specific opportunity there and who's winning that space?
```

The prompt defines the segment with an explicit employee range and asks for two things, the opportunity in that segment and the companies that are winning it.